Between 2,000 and 100,000 pages of unstructured records can make up a single personal injury case file, according to Anthropic's case study on Eve Legal, a platform for plaintiff law firms. Before automation, a paralegal worked through those pages line by line. The goal was a document covering the client's injuries in ledger form, the timeline of treatment, the cost, and the aftermath. This document is known as a medical chronology.